**Q: What do I get back if the math-olympiad skill can't fix its proof? A best guess?**

You get an honest abstention instead. Under step 7 of Anthropic's math-olympiad skill, called calibrated abstention, if 3 revise cycles all fail, the skill stops and reports in this form:

```
**Verdict**: no confident solution

**What was tried**: [approaches]
**What WAS proven**: [any lemma or partial result that survived verification]
**Where it breaks**: [the unfixed hole]
```

The skill's instruction is not to guess, because it holds that a wrong confident answer is worse than an honest "couldn't solve it." The metric it cares about is conditional accuracy, which asks whether the skill is right on the occasions when it says "solved."